Can Anthropic edit what your team wrote in reply to a Safety Case? In the Enterprise Frontier Safeguards beta it can't: its identities have no ability to write or alter those replies in your bucket, on Amazon S3 or Google Cloud Storage. Reading is allowed, for both the Safety Cases and the replies, and on S3 it goes through the review role. The replies are called Safety Case Responses.